**Go equivalent of an ordered catch chain for Claude API errors**

*In Java I write `catch (NotFoundException)`, then `catch (RateLimitException)`, then `catch (AnthropicServiceException)` around my Claude API calls. How do I get the same branching in Go?*

Use two steps. First declare `var apierr *anthropic.Error` and call `errors.As(err, &apierr)` to unwrap the `err` that the call returned. Then branch on `apierr.StatusCode`, for example with a `switch`.

Your Java code orders its clauses from the most specific class to the base class, which works because the Java SDK has a class per status. The Claude API Go SDK uses the single `*anthropic.Error` type for all non-2xx responses, so unwrapping and switching on the status code takes the place of that chain. The `default` case does the job of the final base-class clause.